The Amplitude connector for Claude includes the tools `query_amplitude_data`, `render_amplitude_chart` and `run_amp`. On the connector's Claude marketplace listing, each of the three is the only tool with its prefix: no other name among the 24 tools begins with `query_`, `render_` or `run_`. The connector lets users search, access and get insights on their Amplitude data.